Ranking connectors by `read_call_count`, `write_call_count` or `unclassified_call_count` fails with a 400 whenever the requested dates include a day before 2026-05-29. The other two sort fields are `distinct_user_count` and the default, `connector_name`, and a field outside these five is a 400 as well. All of them are values of `order_by` on Get Connector Usage, the beta Claude API endpoint for Claude Enterprise organizations holding a `read:analytics` key:

```
GET /v1/organizations/analytics/connectors?date=2026-03-02&order_by=distinct_user_count
```